# Message Batches API: supported Claude models and platforms

The Message Batches API is supported by all active Claude models. That includes Claude Fable 5.2, Claude Mythos 5.2, Claude Opus 5.6, Claude Sonnet 5.6 and Claude Haiku 5.5, as well as earlier models such as `claude-haiku-4-5-20251001` and `claude-opus-4-5-20251101`. Its status is stable on three platforms: the Claude API, Claude Platform on AWS, and Claude Models on Google Cloud (Anthropic managed).